Out of habit, game developer Sun-hee confirms prompts in Claude Code by pressing Down and then Enter. After updating, she ran `/compact` in a subagent's view, pressed those keys, and the question was answered No.

Claude Code 2.1.331 reordered several confirmation questions so that Yes is listed first. The change covers the question for stopping auto-connect in `/ide`, and the questions for `/clear`, `/compact` or `/rewind` in a subagent's view.

The starting selection didn't move: these questions still start on No. With Yes now above it, pressing Down then Enter answers No. To confirm one of these actions in 2.1.331, Sun-hee has to drop the old keystroke habit and move the selection to Yes, at the top of the list, before pressing Enter.